**Q: If I set `limit=50` when listing plugin versions in Python, do I lose anything past the fiftieth? And which end of the history comes first?**

You lose nothing when you iterate over the result. The Anthropic Python SDK fetches further pages automatically as the loop advances:

```python
client = anthropic.Anthropic()
plugin_id = "plugin_01Hq3vX8kZcN2mB7pR4tY9wL"

for version in client.organization.plugins.versions.list(plugin_id, limit=50):
    print(f"{version.id}: {version.manifest_version}")
```

`limit` accepts any value from 1 to 1,000. The Claude Enterprise Plugins API orders the list by `created_at` descending, so the newest upload prints first, and it is the version that the plugin's `latest_version_id` identifies. Listing requires an Enterprise Admin API key with the `read:plugins` scope.